**Handing a tracer provider to a Ruby Claude API client**

To state explicitly which OpenTelemetry tracer provider a Claude API client uses, Ruby code passes the provider when the client is constructed. Trace settings travel the same way, in the same hash. With the Anthropic Ruby SDK, the provider goes under `tracer_provider:` and the trace settings go under `traces:`. Neither key is a top-level argument here: both belong inside the hash given to the `open_telemetry:` option of `Anthropic::Client.new`.

```ruby
require "anthropic"
require "opentelemetry/sdk"

client = Anthropic::Client.new(open_telemetry: {tracer_provider: OpenTelemetry.tracer_provider, traces: {content_mode: :content}})
```